A Zoom Contact Center App built on the Zoom Apps SDK follows a four-part lifecycle, according to the samples validation reference in the contact-center skill of the partner-built Zoom plugin for Claude. The app first configures capabilities. It then queries the engagement context and status, subscribes to engagement change events, and persists its state by `engagementId`. The reference lists this as a confirmed pattern after checking it against Zoom's samples.